**I've got a bug fix and a new feature going in the same repo. Does Claude Code Desktop make me do them one after the other?**

No. Claude Code Desktop, the Code tab of the Claude desktop app, supports parallel sessions, which you open from the sidebar to work on multiple tasks at once. A session is a conversation with Claude about your code, so the bug fix can have one session and the feature another.

Each parallel session can also run in its own Git worktree. That part is optional, so you can open several sessions with or without worktrees. To follow what one session has running, open the tasks pane, which shows its subagents and background commands.